**We have a noisy load-test script in Ruby that hits the Claude API. Do I really have to rip out the whole `OpenTelemetry::SDK.configure` block to keep its calls out of tracing?**

No, the Anthropic Ruby SDK has a switch on the client itself. Passing `false` as the `open_telemetry:` option of `Anthropic::Client.new` turns off OpenTelemetry tracing for that client:

```ruby
quiet_client = Anthropic::Client.new(open_telemetry: false)
```

The same option otherwise takes a hash of tracing settings, so a traced client can be created alongside the quiet one:

```ruby
client = Anthropic::Client.new(open_telemetry: {tracer_provider: OpenTelemetry.tracer_provider, traces: {content_mode: :content}})
```

Send the load-test traffic through `quiet_client`, keep `client` for the calls you want traced, and leave your OpenTelemetry configuration block where it is.